When a translation error occurs, a Zoom Windows Meeting SDK application is notified and handed two language objects: `spokenLanguage` first and `transcriptLanguage` second, both pointers to `ILiveTranscriptionLanguage`. To handle the error, the application's caption listener overrides a virtual method of `IClosedCaptionControllerEvent`. The Zoom plugin's Windows captions guide, in Anthropic's knowledge-work-plugins repository, gives that method's name as `onLiveTranscriptionMsgError`.